**Q: I assumed any paying Claude customer could use Claude Mythos 5.2 if they asked for it by name. Not so?**

Not so. Claude Mythos 5.2 (`claude-mythos-5-2`) is available only to organizations verified through Anthropic's verification programs, and the Cyber Verification Program is one example of such a program. An organization without that verification cannot use the model.

You do not lose capability as a result. Claude Mythos 5.2 has the same capabilities as Claude Fable 5.2 (`claude-fable-5-2`), which is Anthropic's most capable model open to all customers. An unverified organization that wants that level of capability for demanding reasoning or long-horizon agentic work can build on Fable 5.2 instead.